`chatbot.process_user_input(user_msg)` produces the reply text in the Python Streamlit app of Anthropic's Claude customer support example, where `chatbot` is the `ChatBot` object that wraps the Anthropic SDK. The app calls it inside an assistant chat bubble while a spinner shows, and writes the result into an `st.empty()` placeholder.

```python
if user_msg := st.chat_input("Type your message here..."):
    st.chat_message("user").markdown(user_msg)

    with st.chat_message("assistant"):
        with st.spinner("Eva is thinking..."):
            response_placeholder = st.empty()
            full_response = chatbot.process_user_input(user_msg)
            response_placeholder.markdown(full_response)
```

Before that call, the customer's own message is echoed as Markdown.